A civil engineering contractor bills Claude Enterprise usage back to individual bridge and road jobs. Today a developer matches project titles against a lookup table, and the match fails whenever someone renames a project.

Project tags classify Claude Enterprise usage and cost, and the Admin API manages them in beta. On an Enterprise Admin API key, `read:project_tags` reads the organization's tags, each tag's list of values, and the tags set on each project. `write:project_tags` adds values to a tag's list and sets or removes the tags on each project. A sync script would add a value for each new job, tag the right projects, and hold both scopes so it can check what is already set.

Both scopes act on projects across the organization, private projects included. The Claude Help Center article "Track spend by cost code with project tags" says which organizations can use project tags.